**Budget exercise: a month of product-description summaries on Claude Haiku 4.5**

An online shop summarizes its catalog with Claude Haiku 4.5. In one month the job sends 10 million input tokens and receives 2 million output tokens.

**Base price.** Input costs $1 and output $5 per million tokens (MTok). The month comes to 10 × $1 + 2 × $5 = $20.

**With the Batch API.** Claude Haiku 4.5 gets a 50% discount on input and on output when requests go through the Batch API. The same traffic costs $5 + $5 = $10.

**A separate case: prompt caching.** A second service at the shop reads 30 million tokens from the prompt cache. A cache read on Claude Haiku 4.5 costs $0.10 per million tokens, so those reads total $3, against $30 at the base input price. Cache writes are priced separately, at $1.25 per MTok for the 5-minute cache and $2 per MTok for the 1-hour cache.

The $0.10 figure belongs to this model. Cache read prices differ by model, so a forecast for another model needs its own number from the full price list at https://platform.claude.com/docs/en/about-claude/pricing, which covers batch discounts and prompt caching rates.

**How far ahead to plan.** Claude Haiku 4.5 is Active (legacy), with a commitment that it will be retired no sooner than October 15, 2026. A forecast that runs beyond that date should be checked against https://platform.claude.com/docs/en/about-claude/model-deprecations, where every Claude model's status and retirement commitment is published, and should consider a move to Claude Haiku 5.5.